While debugging a gateway for a university's room-booking system, Devon decodes a token from Claude and finds several short field names holding large numbers. He wants to know how long the token lasts and why one time is earlier than the issue time.

The identity token that Claude Tag presents through Federated agent access carries these lifetime claims:

| Claim | Meaning |
| :- | :- |
| `iat` | Issue time, in seconds since the Unix epoch |
| `nbf` | 15 seconds before `iat` (current behavior, may change) |
| `exp` | 10 minutes (600 seconds) after `iat` |
| `jti` | A unique ID for this token |

Libraries check `nbf` automatically, so Devon has no reason to hard-code the 15-second offset, which may change. For `exp`, his gateway should allow up to 60 seconds of clock skew.